**Listing External Storage with AWS credentials**

AWS credentials take the place of `Authorization: Bearer $ANTHROPIC_API_KEY` when an organization's External Storage is listed through AWS. curl's `--aws-sigv4` option signs the request for the chosen region and the `aws-external-anthropic` service, while `--user` supplies the access key ID and secret access key:

```bash
curl https://aws-external-anthropic.$AWS_REGION.api.aws/v1/organizations/external_storage \
    -H 'anthropic-version: 2026-10-21' \
    -H 'anthropic-beta: efs-2026-10-01' \
    --aws-sigv4 "aws:amz:$AWS_REGION:aws-external-anthropic" \
    --user "$AWS_ACCESS_KEY_ID:$AWS_SECRET_ACCESS_KEY" \
    -H "x-amz-security-token: $AWS_SESSION_TOKEN" \
    -H "anthropic-workspace-id: $ANTHROPIC_AWS_WORKSPACE_ID"
```

The host is regional instead of `api.anthropic.com`. This is the Claude Platform on AWS form of the beta List External Storage endpoint.